**Pull request description: remove `httpx` from our Claude API client setup**

**Why.** We are adopting version 1 of the `anthropic` Python package. From 1.0 onward its HTTP layer is `httpx2`, not `httpx`. Our client module still built its timeout with `httpx.Timeout`, and an object from the `httpx` package is either rejected by the SDK or fails once a request is sent. The same applies to `httpx.Client`, transports and limits.

**Change 1: timeouts.** The client now uses `anthropic.Timeout`, which offers separate `read`, `write` and `connect` keywords:

```python
import anthropic

client = anthropic.Anthropic(
    timeout=anthropic.Timeout(60.0, read=5.0, write=10.0, connect=2.0),
)
```

No HTTP library import is needed for this, because `anthropic.Timeout` is the very same class as `httpx2.Timeout`. Scripts that pass a bare float, such as `timeout=20.0`, are untouched, since the SDK reads a float as a number of seconds.

**Change 2: imports.** One helper module constructs HTTP-layer objects for the SDK directly. Its import line now reads:

```python
import httpx2 as httpx
```

With the alias, the name `httpx` in that module refers to `httpx2`.

**For reviewers.** Please search for any remaining plain `import httpx` whose objects reach an Anthropic client. Because the failure can wait until request time, a client that constructs cleanly does not prove the code is fixed. Other repositories with `httpx`-era code can follow the v1 migration guide at `https://github.com/anthropics/anthropic-sdk-python/blob/main/MIGRATION.md` or run the `/claude-api upgrade python` command.